A code reviewer is reading a sample customer support agent and wants to know whether it ties requests to the right customer, and whether that logic was ever exercised on a live model.

The sample is the support-desk example in the single agent loop kit (GitHub repository anthropics/single-agent-loop-kit). Its README lists five changes to the example: each task names the customer who is signed in, the runner checks task ids, a subagent's write needs a write gate, the router refuses a call it did not declare, and `single_loop/`, the version after migration, checks who owns a record. All five were made after both real-model runs and were checked offline only. The reviewer can find the ownership check in `single_loop/`, a version that the README says was not run on a real model.